**Q: I'm implementing MCP 2026-07-28. My server is in the middle of handling a tool call and needs the user's input. Do I send the client a separate request and hold the tool call open until it answers?**

No. In Model Context Protocol (MCP) version 2026-07-28, elicitation, which is how a server requests information from the user, follows the Multi Round-Trip Requests (MRTR) pattern. The server answers the original request.

When your server needs user input while processing a request such as `tools/call`, it responds with an `InputRequiredResult`. The `inputRequests` field of that result carries one or more `elicitation/create` requests, so a single response can ask for several things. The client then gathers the input from the user and retries the original request with the answers attached, and your server completes the retried request using the new information.